**Q: A teammate told me the Zoom queue read scope also lists business hours and closure APIs, not just queues. True?**

Your teammate is right. The Zoom plugin for Claude's classic OAuth scopes reference associates `contact_center_queue:read:admin` with List business hours, Get business hours, List closures and Get a closure set. Those four APIs appear under `contact_center_operating_hours:read:admin` as well.

On the queue side, the scope covers listing and getting queues and listing queue agents, supervisors, templates, dispositions and disposition sets. It also covers getting a queue's operating hours, getting inbox access queues and listing a queue's scheduled callbacks availability.